You don't have to abandon an AWS account just because a second Anthropic organization used it. For Enterprise Frontier Safeguards (in beta) storage on Amazon S3, first make sure the deployed file is the one the Claude Console dialog issued for this bucket, then run the test once more. Continued failure, or an account that no other organization ever used, calls for a fresh bucket name with separate key and roles, entered through **Connect storage**. Should the replacement fail the same way, report it to your Anthropic account team. These steps address the check worded "Another organization's External Storage".